**Incident review: a half-applied workspace limit change and an overwritten Console edit**

*What happened.* A script called Set Workspace Rate Limits in Claude Platform's Rate Limits API (part of the Admin API; setting limits is unavailable on Claude Platform on AWS). It sent three entries for one model group: `requests_per_minute`, `input_tokens_per_minute` and `output_tokens_per_minute`. The request returned an error, and the operator assumed that nothing had changed. In fact the first entry had been saved.

Meanwhile a colleague lowered the requests-per-minute limit by hand. She used the Rate limits page in the Claude Console, chose the workspace from the **Workspace** dropdown menu, and clicked **Edit** beside the model. The operator later resent the original request, and her value was replaced.

*Why the failure was partial.* The endpoint works in two stages. It first checks the entire request, and a single invalid entry at this stage causes a 400 error with no change at all. A request that passes is then applied entry by entry. When one entry fails to apply, the call returns an error and the earlier entries remain in place. Our failure came in this second stage.

*Why the resend overwrote her edit.* Every entry sets or clears an absolute value, which makes repeating a request safe. It also means that the repeat replaces whatever anyone else changed in the meantime on the limiter types it names.

*Actions.*
1. The script now logs the status code. A 400 points to an invalid request or an archived workspace. A 404 means that the workspace wasn't found or that `rate_limit_id` names a group the workspace can't use.
2. Operators check with Console editors before a delayed resend.
3. Requests name only the limiter types that they intend to change.